Hosted on Azure deployments of Claude in Microsoft Foundry keep data in two places. Anthropic processes prompts and completions on Azure infrastructure, and retained content is stored there too, including content that Anthropic's safety systems flag for Anthropic's review. Operational data, which holds no prompts or completions, is stored on Anthropic's systems outside Azure. Safety classifier scores, identifiers, and usage and billing data are examples of that second category.